Saily is an eSIM store that appears as a plugin in the Claude marketplace, at claude.com/marketplace/plugins/saily. It sells mobile data plans meant for travel, and its listing gives their reach as 190+ countries. The listing's tagline reads "Browse and buy eSIM data plans for 190+ countries," and an "Add to Claude" link sits beneath it. AI agents reach the store through the Saily MCP (Model Context Protocol) server.